The opaque placeholder is what sandbox code in Claude Managed Agents (beta) receives when it reads an environment variable backed by a vault credential of type `environment_variable`. It stands in for the secret until egress, the point where a request leaves the sandbox. The real value then replaces it under two limits: substitution covers request headers and body only, and it happens only when the request goes to one of the credential's allowed hosts. A placeholder in the URL path is never substituted.